**Auto-connect** (`oauth.autoConnect`, Claude Desktop 20.10192.0 or later) accepts the Windows account for a managed MCP server without comparing names when Claude Desktop doesn't know who the user is. That happens if users sign in neither with a Claude account nor to a bootstrap server, and the organization uses an API key, a credential helper, AWS sign-in, an AWS profile, gcloud sign-in, or a Google credentials file for the model provider. In this case, if several people have used Claude Desktop under that Windows account, Claude Desktop doesn't try the sign-in.